**Q: When my skill records which tools an owner has, should it save `small-business:trello` so later skills know the exact entry? This is for Anthropic's small-business plugin.**

Save the product name instead. The plugin's `shared/connector-neutrality.md` says that the `Connected tools` line in the business context stores product names only. The reason it gives is that a later skill should never inherit a registration name, meaning a plugin-prefixed label such as `small-business:trello` that Cowork assigns when it registers a server declared by the plugin. Text shown to the owner follows the same practice: it names the product, "Trello," and never `small-business:trello`.